Checking whether a vault of agent credentials has been archived takes one attribute in the Anthropic Terraform provider (public beta). A null value means the vault is not archived, and otherwise the String gives the time of archiving. That read-only attribute is `archived_at`, on the `anthropic_beta_vault` data source. The same data source carries two RFC 3339 timestamps, also read-only Strings, named `created_at` and `updated_at`.

```hcl
data "anthropic_beta_vault" "credentials" {
  vault_id = "<unique identifier of the vault>"
}

output "is_archived" {
  value = data.anthropic_beta_vault.credentials.archived_at != null
}
```